**Q: We called our bot account `ci-deploy-bot` back when it only handled deploys, and now it does a lot more. Can I rename it through the Claude API?**

A service account's `name` cannot be changed. The Update Service Account endpoint, `POST /v1/organizations/service_accounts/{service_account_id}`, treats exactly two fields as mutable: `description` and `organization_role`. You can record the bot's wider job in its description, which takes up to 2000 characters:

```json
{
  "description": "Handles deploys, release tagging and nightly builds"
}
```

The role can be set to `"admin"` or `"developer"` in the same request, though `admin` may require an interactive credential (a user OAuth token or a Console session). The call needs an OAuth access token with the `org:admin` scope, not an Admin API key, and it fails with a 400 if the account is archived.